A reef-aquarium monitoring agent should fetch water readings from `sensors.example.com`. The developer stored the sensor key, named that host as its permitted destination, and still sees the connection fail.

Claude Managed Agents (beta) requires permission in two places. A vault credential's `networking` list decides where the real secret may be swapped in, but it opens no host. The environment must allow the host too, through `allowed_hosts` when its networking is `limited`. In Python, a cloud environment that does so looks like this:

```python
environment = client.beta.environments.create(
    name="aquarium-monitor",
    config={
        "type": "cloud",
        "networking": {
            "type": "limited",
            "allowed_hosts": ["sensors.example.com"],
        },
    },
)
```

Once `sensors.example.com` appears both here and on the credential, sandbox code can reach the host and its HTTPS requests carry the real key. Environment variable credentials like this one are not available with self-hosted sandboxes.